After a trade show, an account executive has a handful of new people to follow up with. One existing prospect answered her by phone, another asked to stop hearing from the company, and several messages are waiting for her in Reply.io.

She can clear this list through Reply.io MCP for Claude, which connects her Reply.io account to Claude once she signs in. The plugin lets her add and update contacts and companies, so the new people and their employers go into the account. She can enroll those contacts in sequences. The prospect who phoned can be marked as replied, and the one who asked to stop can be marked as opted out. For the waiting messages, the plugin lets her read inbox threads and reply to them, all without opening the Reply.io dashboard.